`prefix_diff.py` and `drop_block_probe.py` are the two scripts that ship with the preserved-thinking migration workflow for the Claude API, under `shared/preserved-thinking-migration/`. Preserved thinking is the check, on models such as Claude Fable 5.1 and Claude Haiku 5.5, that a replayed `thinking` block still matches the conversation that produced it. Both scripts are written in Python 3 and have no dependencies. Credentials are needed only when the probe runs in one of its live modes, and neither script prints them.